**Q: Our project has a `permissions.allow` list, and I assumed Claude Code applied it as soon as I opened the folder. Instead I see "Ignoring 4 permissions.allow entries". Is the syntax wrong?**

The cause is trust, not syntax. The full message has this form:

```
Ignoring N permissions.allow entries from ... this workspace has not been trusted
```

Claude Code disregards a workspace's `permissions.allow` entries until that workspace has been trusted, so their presence in the project is not enough. `N` is the number of entries being skipped, four in your case. Those entries stay out of effect for as long as the workspace remains untrusted.